**`claude --resume <session-id> --bg`**

This Claude Code command resumes a session in the background:

```
claude --resume <session-id> --bg
```

Version 2.1.257 (September 1, 2026) changed what it did when nothing was running the named session: it continued that session under its own ID. Earlier versions silently started a copy instead. In cases where a copy was still made, Claude Code now announced it.